**What a network team opens for Claude Desktop on 3P**

A network team preparing a firewall for Claude Desktop on third-party (3P) has several sorts of traffic to account for. Some hosts are always required, and others belong to the inference provider. A third set covers updates, telemetry, and services, a fourth covers optional features, and the last serves updates inside the virtual machine. Together these make up the five host groups in the product's firewall rules.